**Claude sends my authorization server a URL as its `client_id`. What should `/authorize` validate before I trust it?**

That URL points to a Client ID Metadata Document (CIMD), which holds Claude's registration details. For an MCP connector, your `/authorize` endpoint should run these checks:

1. Fetch the `client_id` URL and confirm that the document's own `client_id` field equals that URL.
2. Compare the requested `redirect_uri` exactly against the document's `redirect_uris`.

Loopback URIs are the exception to exact matching. Compare `http://127.0.0.1/…`, `http://[::1]/…` and `http://localhost/…` with the port ignored, because Claude Code is a native client that binds an ephemeral port at runtime. As an optional extra check, you can require non-loopback `redirect_uris` to share the origin of the `client_id` URL.